Verifying an incoming Zoom webhook takes two values from the request headers, a signature and a timestamp, and neither is enough alone. The timestamp goes into the signed string, while the signature is the value to match. According to the `setup-zoom-webhooks` skill in the Zoom plugin for Claude, the timestamp arrives in `x-zm-request-timestamp` and the signature in `x-zm-signature`.

```javascript
const signature = req.headers['x-zm-signature'];
const timestamp = req.headers['x-zm-request-timestamp'];
const body = req.rawBody ? req.rawBody.toString('utf8') : JSON.stringify(req.body);
const payload = `v0:${timestamp}:${body}`;
```